**Standards and timing for the TRES Finance Revaluation report**

Revaluation, a TRES Finance report, supports both US GAAP and IFRS standards. The tres-report-advisor catalog in the TRES Finance plugin for Claude Code says to generate it at period-end for mark-to-market journal entries. Besides period-end mark-to-market, its listed use cases are impairment testing (ASC 350), fair value reporting (ASU 2023-08) and the IFRS revaluation model (IAS 38).